**Q: I run a pool company, and I'm guessing the usual advice about Q4 being peak season doesn't apply to me. Does Claude's content-strategy skill see it that way too?**

It does. The content-strategy skill in Anthropic's Small Business plugin warns that generic seasonal benchmarks such as "retail peaks in November" are true for many businesses but not all. Pool companies are one of its examples: they peak May–August, so Q4 retail benchmarks don't apply to them. A tax prep service is another, with its peak in March.

Because generic benchmarks can steer a plan wrong, the skill tells Claude always to ask the user, "Does this seasonality match your reality?" For a pool business, the suggested check is "Do your sales match May–August peak?"